**Q: I've done turnover reporting for years and always split out the departures we wish hadn't happened. Anthropic's people-report skill tracks that separately from total attrition, right?**

Right. The people-report skill in Anthropic's human-resources plugin (knowledge-work-plugins repository) lists regrettable attrition rate, the departures you describe, as its own retention metric. It sits beside overall attrition rate, which the skill defines as voluntary plus involuntary departures. Two more metrics complete the retention category: average tenure and flight risk indicators, which are signs that an employee may leave. That makes four retention metrics in total: overall attrition rate, regrettable attrition rate, average tenure, and flight risk indicators.